# How to set up a Slack channel with the Claude Tag API

These steps need a Claude Enterprise plan, since the Claude Tag API is a beta offered only on that plan, and an API key with the `read:claude_tag` and `write:claude_tag` scopes saved in `ANTHROPIC_API_KEY`.

**1. Find Slack's IDs.** Open the channel in Slack in a browser and read the address. In `https://app.slack.com/client/T01ABCD2EFG/C05HJKL6MNP`, the workspace ID is `T01ABCD2EFG` and the channel ID is `C05HJKL6MNP`. When the first ID begins with `E`, reopen Slack through the workspace's own URL to get the ID that begins with `T`.

**2. For a private channel, add Claude in Slack before going further.**

**3. Send the setup request**, with the version and beta headers included:

```bash
curl -X POST \
  "https://api.anthropic.com/v1/organizations/claude_tag/slack_channels" \
  -H "content-type: application/json" \
  -H "x-api-key: $ANTHROPIC_API_KEY" \
  -H "anthropic-version: 2026-10-21" \
  -H "anthropic-beta: experimental-claude-tag-2026-10-21" \
  -d '{
    "slack": {
      "workspace_id": "T01ABCD2EFG",
      "channel_id": "C05HJKL6MNP"
    },
    "settings": {
      "enabled": true,
      "instructions": "Answer in the language of the question."
    }
  }'
```

**4. Keep the `id` from the response.** It begins with `slch_`, and later requests that read or change the channel put it in their path. Storing it as `CHANNEL_ID` keeps it handy.

**5. Have someone add Claude to the channel in Slack** if Claude isn't there yet. The API call configures the channel but never adds Claude to it; a person in the channel has to do that.

Running step 3 a second time does no harm. For a channel that is already set up, the request applies the settings you sent and returns that same channel.